**Tool reference for the Rapid7 Bulk Export plugin**

Eight tools come with Rapid7 Bulk Export, the Claude marketplace plugin for exporting Rapid7 InsightVM vulnerability data and analyzing it through SQL queries. The marketplace listing presents them in this order:

1. `start_rapid7_export`
2. `check_rapid7_export_status`
3. `download_rapid7_export`
4. `load_rapid7_parquet`
5. `query_rapid7`
6. `get_rapid7_schema`
7. `get_rapid7_stats`
8. `list_rapid7_exports`

Every name begins with a verb and contains `rapid7`. The verbs are start, check, download, load, query, get and list, and only `get` appears twice, in `get_rapid7_schema` and `get_rapid7_stats`. Four names refer to exports: `start_rapid7_export`, `check_rapid7_export_status`, `download_rapid7_export` and `list_rapid7_exports`. The last of these is the only one with the plural `exports`. The shortest name, `query_rapid7`, has nothing after `rapid7`.

The listing gives the tools by name only, without parameters or individual descriptions. It does describe what the plugin does as a whole. Vulnerability and asset data is fetched over a connection to the Rapid7 Bulk Export API, that data is then loaded into a local DuckDB database, and SQL query tools are exposed for AI-powered security analysis. Fetching, loading and querying are the three activities that the plugin covers with this set of eight tools.